**Anthropic Ruby SDK: can I step through list results one page at a time instead of using the auto iterator?**

Yes. Claude API list methods are paginated, and the Ruby SDK gives each page two methods for finer control: `#next_page?` tells you whether another page exists, and `#next_page` fetches it. Put them in a loop:

```ruby
anthropic = Anthropic::Client.new
page = anthropic.messages.batches.list(limit: 20)
loop do
  page.data&.each { |batch| puts(batch.id) }
  break unless page.next_page?
  page = page.next_page
end
```

Each pass handles the items in `page.data`, stops if there's nothing further, and otherwise replaces `page` with the following one. Use this form when your code should decide at each page boundary, and use `page.auto_paging_each` when you simply want every item.